Kenji is building a headless bot that joins meetings for a research team. His code compiles, it makes its calls, and then nothing comes back: none of his event handlers ever run.

The zoom-meeting-sdk-windows skill, part of the partner-built Zoom plugin in Anthropic's knowledge-work-plugins GitHub repository, names the likely cause. By its count, 99% of "callbacks not firing" issues in the Zoom Windows Meeting SDK come from a missing Windows message loop, and it labels this the "MOST COMMON ISSUE." The SDK requires a `PeekMessage()` loop in the application, and the skill describes the loop as mandatory, not optional.

Kenji's next step is the skill's guide at `troubleshooting/windows-message-loop.md`. It explains why the SDK needs the `PeekMessage()` loop, how to implement it correctly, and how to diagnose callback issues.